"Developers don't want to abandon the tools they already love and switch to something completely new," said TELUS Distinguished Engineer Justin Watts. For TELUS developers those tools included GitHub Copilot, Cline and VS Code, and they could keep working in them with an AI model that, in Watts's view, enhanced them. Fitting into existing workflows, together with strong instruction-following, is why TELUS picked Claude, according to Anthropic's customer story.